A robotics hobbyist has two small Linux boards with no compiler installed. One is arm64, and the other has a processor that is neither arm64 nor x64. She wants to confine her scripts on both.

Anthropic Sandbox Runtime (srt) blocks Unix socket creation on Linux with a seccomp BPF (Berkeley Packet Filter) syscall filter, applied by a binary named `apply-seccomp`. The package includes pre-built static `apply-seccomp` binaries and pre-generated BPF filters for x64 and arm64. This feature requires no compilation tools or external dependencies at runtime, so the missing compiler on her arm64 board is no obstacle to it.

The second board is different, because other architectures are not currently supported. To use sandboxing there, she sets `allowAllUnixSockets: true` in her configuration. That board then gets sandboxing without Unix socket blocking.